A site reliability engineer named Bram asked Claude Code to run a very chatty load test in the background overnight. By morning the task was gone, having been killed after producing an enormous amount of log output, and he suspects a crash.

A built-in safeguard fits what he saw. Claude Code 2.1.77, released March 17, 2026, began killing background bash tasks if their output exceeds 5GB. The stated purpose was to prevent runaway processes from filling the disk.

The trigger is the amount of output that a background bash task produces, so Bram's fix is to make the load test quieter. If he lowers its logging so that total output stays under 5GB, this particular limit won't end the run.